A governed request is the unit that Inference hooks act on in a Claude Enterprise organization: an inference request behind a user's conversation or session. Anthropic sends its transcript to the organization's AI security server for a verdict, always without system prompts and without tool definitions. A further gap is possible but not certain. Content the user provides outside a message might not be inspected, and that category includes selected code, project documents, project instructions and saved preferences.